The general counsel of a software company has three recurring worries: a contract renewing because nobody cancelled in time, lawyers forgetting why they accepted unusual terms, and house negotiating positions going stale.

Claude for Legal, Anthropic's repository of legal plugins, puts three scheduled agents in its `commercial-legal` plugin. They run on a schedule and have no slash command.

- **Renewal Watcher** scans the contract register for cancel-by and renewal deadlines.
- **Deal Debrief** sweeps signed agreements weekly for deviations from the playbook, the team's standard positions, and prompts the attorney to log context while memory is fresh.
- **Playbook Monitor** watches the deviation log and proposes playbook updates when a clause has drifted.

Each worry maps to one agent. Playbook Monitor proposes updates, and like all output from these plugins its proposals are drafts for attorney review.